An engineer building a coding assistant for a game studio wants Claude to run shell commands, edit source files and keep notes between sessions. She would like the commands to execute on the studio's build machines and the notes to live in the studio's own storage.

Three client-side tools on the Claude API match this design. The bash tool (`bash`) and the text editor tool (`text_editor`) both run in the developer's environment. The memory tool (`memory`) relies on client-side storage, so the studio decides how long the notes are kept.

Each tool is used through `/v1/messages`, and each is eligible for zero data retention (ZDR, in both its Legacy and EFS forms) as well as HIPAA readiness. This differs from the code execution tool, which is eligible for neither arrangement.